**Selecting only the text blocks of a reply**

After a Claude API call returns in C#, an application usually wants the words Claude wrote. The Anthropic C# SDK delivers the reply as a collection of blocks, so the application tests each block and acts only on those that are text. In this loop, `message` came from `client.Messages.Create`:

```csharp
foreach (var block in message.Content)
{
    if (block.TryPickText(out var textBlock))
    {
        Console.WriteLine(textBlock.Text);
    }
}
```

The method doing both the test and the extraction, through its `out` parameter, is `TryPickText`.